Discount codes for Keiko's note-taking app already exist in the system that charges her customers. Before she offers a deal to early adopters, she has one question: can those codes be brought over, or is her payment company left out?

The Claude marketplace listing for the Dealpuffin plugin answers by name. It says Dealpuffin helps founders "sync billing coupons (Stripe, Paddle, Polar)". Those three companies are the billing providers the listing mentions, so Keiko can check her own setup against them. If her app bills through Stripe, Paddle or Polar, her provider is one that Dealpuffin names for coupon syncing.

Syncing, like the plugin's other founder features, works through the Dealpuffin skill and remote MCP (Model Context Protocol), according to the listing. The plugin's tools include `connect_coupon_provider`, `list_my_coupons` and `publish_coupon`.